**The `not_applied` status in fallback credit**

`not_applied` is a value of `usage.fallback_credit.status` in Claude's fallback credit beta (`fallback-credit-2026-07-01`). It means that the retry went through but its token earned no credit. The accompanying `reason` names the check that failed. This is the status to look for when a successful retry was still billed for a cache write, and it is often recoverable: a corrected retry can frequently redeem the token within 5 minutes.